**Claude Opus 3 and the watermark's sampling rule**

*We asked for access to Claude Opus 3 and got it. I assumed advice about watermarks and sampling was only for the 4.x models, so can I keep tuning temperature on it?*

Claude Opus 3 is included in that advice. The model, whose [access is available on request](https://www.anthropic.com/research/deprecation-updates-opus-3), is one of six where you should omit `temperature`, `top_p`, and `top_k` from requests if the output needs Anthropic's text watermark. A tuned, non-default `temperature` on Claude Opus 3 means the generated text might not be watermarked.

The remaining five models under this rule are Claude Opus 4.6, Claude Sonnet 4.6, Claude Opus 4.5, Claude Sonnet 4.5, and Claude Haiku 4.5.